Both developers and end users gain capabilities when an application built on Claude can use services and tools that are hosted elsewhere. On Claude Platform that remote access travels through the MCP protocol, and it comes from servers that several outside companies have deployed. Those servers, which a developer connects with Anthropic's MCP connector API after reviewing their security practices and terms, are known as remote MCP servers.